**How to create a Linked billing user profile with the Anthropic Python SDK**

In Linked billing (beta, Claude API), a user profile is the record in your organization that represents a customer whose Claude organization will pay for requests. Create one profile per Claude organization that will link. If a profile for the customer already exists, skip creation and use that one.

Send two things: a name, and your own identifier for the customer as `reference_id`, which goes inside `external_user_details`.

```python
import anthropic

client = anthropic.Anthropic()

profile = client.user_profiles.create(
    name="Example Customer Inc.",
    external_user_details={"reference_id": "cust_2abc3def"},
)

print(profile.id)
```

The response's `id` has a form such as `uprof_01HV9Z`. Save it with the customer's record right away, because the later approval request names the profile by this ID.

Run the call once per profile. The `reference_id` does not deduplicate anything: every create request produces a new profile, even when the `reference_id` matches an earlier one. Before creating, look in your own customer record for a stored profile ID.

One condition changes the request. If Anthropic has limited your organization to billing customers, also send `"access_type": "passthrough"`, which the code above leaves out. A profile without that value can't be billed by such an organization. When the profile already exists, update its `access_type` rather than creating a replacement.